**Events in my Zoom Meeting SDK Android integration act unpredictably and I can't find a pattern. Could it be how I attach my listeners?**

It could well be. The Meeting SDK Android preflight runbook in the partner-built Zoom plugin for Claude (anthropics/knowledge-work-plugins) includes a fast decision tree that maps symptoms to likely causes, and for random event behavior it names two. Either the listeners were attached multiple times, or they were detached too early. Review where your code adds and removes them. The same runbook places handler registration at SDK initialization and the removal of listeners and subscriptions at component or app teardown.